Data analysts at Lena's company use a notebook assistant that she wrote with the TypeScript Agent SDK. When an analyst gets a warning about a plan usage limit, Lena wants the notice to say whether that account has usage credits switched on. So far she has asked each analyst by hand.

That information arrives on `SDKRateLimitEvent`, the message with `type: "rate_limit_event"` that is emitted when the session encounters a rate limit. On a warning about a plan usage limit, where `rate_limit_info.status` is `"allowed_warning"`, the optional boolean `overageEnabled` reports whether the account has usage credits turned on. It requires Claude Code v2.1.295 or later. The SDK version tracks the bundled Claude Code version, so Lena needs an SDK release with patch number 295 or later.

```typescript
import { query } from "@anthropic-ai/claude-agent-sdk";

for await (const message of query({ prompt: "Summarize the sales data" })) {
  if (
    message.type === "rate_limit_event" &&
    message.rate_limit_info.status === "allowed_warning"
  ) {
    console.log("Usage credits on:", message.rate_limit_info.overageEnabled);
  }
}
```